A postdoc has reached a fork in her structural biology project and opens the proposal she wrote two years ago to see what comes next. Should she simply do what it says?

According to the Decision Tree Navigation skill in Anthropic's bio-research plugin, probably not. It holds that at any decision point a researcher should rarely follow the plan from 2 years ago, because there will be a better alternative. It gives four reasons the landscape changes once a project is under way: initial experiments have taught lessons, new papers have been published, technology has advanced, and assumptions have been tested.

The skill also states that most trainees should spend more time on their project's decision tree, meaning the branch points where alternative paths might emerge. The postdoc would check her old proposal against all four kinds of change before choosing her next step.